Listing, retrieving, updating and removing Claude Enterprise members all go through `client.organization.users` in the Anthropic Python SDK, so a developer might look there for the Admin API call that signs a member out everywhere. That operation is in beta and lives one level over, behind `client.beta`. No header has to be added by hand, since the SDK supplies the required `anthropic-beta: admin-user-sign-out-2026-10-08`. The method is `client.beta.organization.users.sign_out`, shown here beside a non-beta call:

```python
import anthropic

client = anthropic.Anthropic()

member = client.organization.users.retrieve("user_01AbCdEfGhIjKlMnOpQrSt")
signed_out = client.beta.organization.users.sign_out(member.id)
```